Two sessions on the same filesystem would collide over memory, because a store's mount path is fixed by its name (for example `/mnt/memory/user-preferences`) and each session would read and overwrite what the other put there. Starting a new container for each session removes the collision and yields a separate mount that is clean even when an earlier run crashed. That is why Anthropic's claude-quickstarts docker-memory demo uses one container per session.